A contract-drafting startup estimates its Claude Opus 5.5 spend by multiplying all input tokens by one rate, and the result never matches the bill. The app uses prompt caching, which stores a repeated prompt prefix for reuse, and cached tokens have their own prices.

Anthropic's cache duration measurement computed cost from each response's `usage` fields at these Claude Opus 5.5 list prices:

| Token type | USD per million tokens |
| --- | --- |
| Input | $4 |
| 5-minute cache write | $5 |
| 1-hour cache write | $8 |
| Cache read | $0.20 |
| Output | $20 |

The startup can do the same: count each type of token separately, apply its rate, and add the results. As an example, writing one million tokens to the 5-minute cache and later reading one million costs $5.20 USD. The $0.20 read price here is for Claude Opus 5.5; cache-read prices differ by model.